**Switching delegation off without touching workflows**

To stop a Claude Managed Agents agent from delegating while its dynamic workflows configuration stays as stored, send the one setting and leave the other out:

```json
{
  "multiagent": {
    "type": "multiagent_20261001",
    "subagents": { "type": "disabled" }
  }
}
```

Delegation then remains off until a later update turns it on. Had the value been `null`, `subagents` and its contents would have gone back to their defaults, meaning enabled, and `workflows` reacts to `null` the same way. These rules cover updates that keep the `multiagent_20261001` type (beta, not on Amazon Bedrock).